**`claude-mythos-5-1` and `claude-fable-5-1` in both roles**

`claude-mythos-5-1` and `claude-fable-5-1` are broad advisors and selective executors in the Claude API advisor tool (beta). Placed in the tool definition's `model` field, either one can advise every supported executor apart from `claude-fable-5-2` and `claude-mythos-5-2`. Placed in the request's top-level `model` field, which makes it the executor, either one accepts four advisors and no more: `claude-mythos-5-2`, `claude-fable-5-2`, `claude-mythos-5-1` and `claude-fable-5-1`. An invalid pairing returns `400 invalid_request_error`.